After adding an MCP server to a Docker Compose install of an MCP tunnel in Claude Enterprise, confirm that the proxy has a route for it. The tunnel client's names sit under `servers` in `config/tunnel-client.yaml`, the proxy's routes sit in `config/mcp-proxy.yaml`, and every such name requires a route. Adding the missing routes is the fix for the proxy log error `no route for host`.